**After an interrupt, is the tool still executing?**

It may well be. When a Claude Managed Agents (beta) session with async tools is interrupted during a tool call, code on the client's side continues, and a self-hosted worker can still go ahead with the call. Whatever result the client later submits is disregarded if the server has already closed the call. To notice that this has happened, the client watches for an error result written by the server, which marks a server-closed call.